Reviewing a reprice plan, a reconciliation specialist sees that two swaps were left untouched. In one, the token that went out has no fiat value recorded; in the other, the outgoing side adds up to $0. The tres-asc845-swap-reprice-skill in the TRES Finance plugin for Claude Code sets the received (inflow) legs of a swap from the value of the surrendered (outflow) legs, and its error handling covers both cases.

When the outflow `fiatValue` is null, the skill skips the transaction and flags it, which brings the missing value to the specialist's attention. When the outflow total is $0, the skill skips the transaction because there is nothing to propagate to the inflows. Neither swap has its inflow values changed.